The Greenhouse MCP server, the official link between Claude and a Greenhouse recruiting workspace, includes tools for bulk updates and bulk user management. Its Claude marketplace listing shows these names:

```
bulk_update_users
bulk_update_departments
bulk_update_offices
bulk_update_openings
bulk_update_custom_field_options
bulk_update_blocked_spam_sources
bulk_activate_users
bulk_deactivate_users
bulk_revoke_permissions_users
```

The first six are update tools, and the last three activate users, deactivate users and revoke users' permissions.